**Q: My Anthropic telemetry destination shows `invalid address` as its last error. What does that mean, and what other messages might I run into?**

The message `invalid address` covers two situations: a hostname that doesn't exist, and an address that isn't publicly routable. The wording is the same for both, so check each possibility.

It appears in `delivery_health.traces.last_error`, the attribute of the Anthropic Terraform provider's `anthropic_beta_telemetry_destinations` data source that describes the most recent failed delivery. Other example values are `temporary DNS failure`, `TLS failure`, `timeout`, `connection failure`, `HTTP error (status 503)` and `redirect (status 301)`.